**I maintain an MCP implementation, and users keep asking for remote `$ref` fetching in JSON Schemas. Can I add it and stay compliant?**

Yes, as an opt-in feature. The Model Context Protocol (MCP) specification 2026-07-28 forbids automatically dereferencing a `$ref` that resolves to a network URI, but implementations MAY offer a mode that fetches non-local `$ref`s. That mode MUST be disabled by default.

When a user turns the mode on, it SHOULD apply these safeguards:

- It enforces an allowlist of hosts or, at minimum, rejects loopback, link-local and private network addresses.
- It applies timeouts and size limits to the fetches.
- It logs the URIs that it dereferences.

If an external `$ref` remains unresolved and the schema fails to validate as a result, the schema SHOULD be rejected rather than silently treated as permissive.